At a craft brewery, the cellar assistant can trigger a remote tool that plots fermentation curves. To let Claude look at a plot, the developer downloads it separately and attaches it to a second request.

The MCP connector's image beta removes that detour. The connector lets the Messages API call tools on remote Model Context Protocol (MCP) servers. When `mcp-client-2026-11-21` is the request's only MCP beta header, Claude receives each chart or screenshot that a tool returns, and the response includes it. Combining it with another `mcp-client` header returns a 400 error.

The API can leave images out, and it always does for Claude Mythos Preview, Claude 4.7 or earlier models, tool errors and Microsoft Foundry deployments hosted on Azure.

Connect only servers that the brewery trusts. Each image reaches Claude before the developer's code can inspect it, and it can contain text meant to steer Claude.